**Q: I assumed the Claude Tag Skills view was an Enterprise-only feature. We're on a Team account, so we're out of luck, correct?**

No, Team accounts are included. Anthropic's changelog entry from October 26, 2026 lists the beta Skills view in Claude Tag analytics for both Team and Enterprise account types. The same entry names Slack as the surface, since the view reports how often Claude runs skills attached in Slack channels, and it files the feature under the IT and admins department. A Team organization using Claude Tag in Slack is among the account types the feature is listed for.